A new operations manager at a logistics firm is told that leadership wants a short weekly note from her team, organized under three words that all start with P. She wonders whether Claude has ready-made instructions for that kind of note.

Anthropic publishes such instructions in its GitHub repository anthropics/skills. Skills there are folders of instructions, scripts and resources that Claude loads dynamically to do better on specialized tasks. Inside the internal-comms skill, the file `skills/internal-comms/examples/3p-updates.md` instructs Claude on writing a 3P update. The abbreviation 3P stands for "Progress, Plans, Problems," and those three words are the three parts of the update. The file describes the audience, where to look for information, a workflow and a strict format, so it is the file for her to read or point to.